Sometimes colleagues without ledger access need to see a Claude dashboard's numbers. One setting serves them results through your connection instead of theirs, and it covers anyone added to the dashboard afterward too. The exposure is wider than the charts suggest: whatever a shared query returns is visible to viewers, on the page or not, and when they change its parameters it still executes under your access. Review the query behind each chart first. The setting is live sharing, which is in beta, requires your organization's permission, and has to be turned on by you.